**Headroom on the old model doesn't describe the new one**

A service that runs comfortably within its limit on `claude-fable-5` has learned something about the limit shared by Claude Fable 5 and Claude Fable 5.1, and nothing more. Once requests name `claude-fable-5-2`, they count against a different limit. For that reason, a Claude Platform migration should include reviewing the separate Claude Fable 5.2 rate limit before any production traffic is redirected.